**The response-between-results rule (async tools, Claude Messages API)**

This rule says that any two `tool_result` blocks for one async call need a response from Claude between them. An async call is one whose first result has `status: "running"` and whose later output arrives in further results with the same `tool_use_id`. The separator has to be an actual response. The Messages API merges consecutive `user` messages, so an additional `user` message placed directly after the first one leaves the two results unseparated.